Users who want information on private companies inside Claude can find a marketplace entry described in five words, "Predictive intelligence on private companies." That phrase is the tagline of the CB Insights plugin. Its page sits in the Claude plugin marketplace under the address claude.com/marketplace/plugins/cb-insights, and the page includes a link labeled "Add to Claude" for adding the plugin.